**How often should I be checking paid campaigns versus swapping out creative?**

The performance-report skill in Anthropic's Marketing plugin gives a continuous optimization cadence, a schedule of recurring marketing checks, that puts those jobs at different intervals. Daily, monitor paid campaigns for budget pacing, anomalies and disapproved ads. Weekly, review channel performance, pause underperformers and scale winners. Bi-weekly, refresh ad creative and test new variants. Under that schedule, paid campaigns get a look every day, decisions to pause or scale come out of the weekly review, and new creative arrives on the bi-weekly rhythm.